A weather-dashboard company wants its Claude agent to pull readings from the company's own data server. The agent has no use for other hosts, and the Rust developer has so far only written "use our server and nothing else" into the prompt.

Limited networking on a Managed Agents (beta) environment puts that choice in configuration. In the Anthropic Rust SDK, the setting starts from `BetaLimitedNetworkParams::new()`. The hosts the agent needs are listed in `.allowed_hosts([...])`, and the result is passed to `BetaCloudConfigParams::new().networking(network)`.

```rust
use anthropic::types::beta::environments::{
    BetaCloudConfigParams, BetaLimitedNetworkParams, EnvironmentCreateParams,
};

let network = BetaLimitedNetworkParams::new()
    .allowed_hosts(["data.example.com"]);
let params = EnvironmentCreateParams::new("my-dev-env")
    .config(BetaCloudConfigParams::new().networking(network));
let environment_id = client.beta().environments().create(params).await?.id;
```

The host name is a placeholder for the company's server. The list belongs to the environment's cloud configuration, so it is written there and not in the agent's parameters.